The treasurer of a gaming company pastes a long string beginning with `0x` and asks which open invoice that payment settles. Before anything can be suggested, the payment's details have to be read from the ledger.

Starting from a hash is Branch A of the `tres-invoice-bill-matching` skill in the TRES Finance plugin for Claude Code. The skill has Claude fetch the transaction from TRES with this GraphQL query:

```graphql
query GetTx($hash: String!) {
  transaction(identifier: $hash, currency: "usd", limit: 1) {
    results {
      id identifier timestamp platform
      children {
        id amount balanceFactor isInternalTransfer
        fiatValue
        sender    { identifier displayName isInternal }
        recipient { identifier displayName isInternal }
        asset { symbol identifier }
      }
    }
  }
}
```

The `children` are the transaction's sub-transactions. Each one carries its `amount`, `balanceFactor`, `isInternalTransfer` flag, `fiatValue`, `sender`, `recipient` and `asset`. Claude needs these fields because its next task is to pick the one sub-transaction that is relevant to the match and determine whether it is an inflow or an outflow.